**How do I get Claude to see my Google Calendar?**

Use the Google Calendar listing in the Claude marketplace, found at claude.com/marketplace/plugins/google-calendar. The page has an "Add to Claude" button, which is how the connection is added. Its tagline reads "Manage your schedule and coordinate meetings effortlessly."

Connecting Google Calendar to Claude serves three broad purposes according to the listing: viewing your schedule, managing events, and coordinating meetings. The connection therefore goes beyond looking at what is already booked, since managing events covers creating and updating them as well.